**How to migrate non-conforming MCP tool names under SEP-986**

SEP-986, a Model Context Protocol (MCP) proposal created on 2025-07-16 that reached Final status, introduced a tool name format that is not backwards compatible for two groups of existing tools: those whose names use disallowed characters and those whose names exceed the length limit. These steps follow its recommendations. Because the proposal is a historical record without later protocol changes, check the current MCP specification and its changelog for authoritative requirements before starting.

1. **Find the affected names.** Look for spaces, commas and other special characters, which tool names SHOULD NOT contain. Spaces and commas are restricted because they cause parsing issues and ambiguity. Also flag anything longer than 64 characters.
2. **Pick a conforming name.** A tool called `update profile` could become `user-profile/update`.
3. **Keep the old name as an alias.** An alias is a second name for the same tool. Non-conforming names SHOULD be supported as aliases for at least one major version, with a deprecation warning.
4. **Update your own material.** Tool authors SHOULD change their documentation and code to use the new format.
5. **Help other implementers.** A migration guide SHOULD be provided to assist them in updating their tool names.

The proposal also sketched how the format could be enforced. A reference implementation could update the MCP core library to validate names at registration time, and existing tools could provide aliases for their new conforming names and warn on deprecated formats. It described this as something that can be provided, along with example code and migration scripts in the MCP repository.